Every afternoon Tomasz, an account manager, opens each of tomorrow's invitations, writes down who is coming, searches his inbox for those names, and then hunts for a free meeting room. The chore crosses two web apps and takes many clicks.

Claude in Chrome, the extension that lets Claude read, click, type and navigate in the Chrome browser, can do this cross-referencing for him. It opens Google Calendar, checks the attendee list of each meeting, switches to Gmail to search for relevant threads with those people, and can book conference rooms. Tomasz logs into Google Calendar and Gmail, leaves both open in tabs, and tells Claude what to look for, for example: "Look at my calendar and help me get ready for tomorrow." Claude surfaces what needs his attention and can fix the gaps it finds.